# Questions and answers: setting up the AskUserQuestion HTML previews demo

These answers cover the Claude Agent SDK demo that shows HTML previews on the options of the `AskUserQuestion` tool, Claude's tool for clarifying questions.

**Is an API key required?** Only when there is no `claude login` session. The SDK runs the Claude CLI, so the CLI's stored OAuth credentials are used automatically. Either method needs Node.js 18+.

**Which commands start it?**

```bash
npm install
cp .env.example .env
npm run dev
```

The `cp` step, followed by replacing the placeholder in `.env` with a key, is skipped by anyone who already ran `claude login`. The app is at http://localhost:5173, where clicking **Run** submits the prefilled prompt.

**Why do the cards take time to appear?** Every preview is a full HTML fragment that has to be generated. The status line shows progress meanwhile.

**What is it built with?** The server, `server.ts`, is a Node.js HTTP server with `ws` for WebSockets and `tsx` for running TypeScript. It calls `query()` and turns SDK stream events into status updates. The client is React 18 on Vite, with react-markdown for Claude's text output and DOMPurify for preview HTML.

**Where are previews drawn?** In `client/App.tsx`, the `QuestionView` component passes `opt.preview` to `dangerouslySetInnerHTML`, with DOMPurify sanitizing the HTML.